SDK connections in GrowthBook, an open source feature flagging and experimentation platform, can be fetched with the tool `get_sdk_connections` and created with `create_sdk_connection`. An AI assistant that needs environments uses `get_environments`, and one that needs projects uses `get_projects`. These four tools are part of the GrowthBook MCP Server, a plugin in the Claude marketplace.